**Q: Roughly one in five U.S. students is chronically absent, per the Panorama case study. Do I have that right?**

Yes, that matches the figure that John Kennedy gave in Anthropic's case study on Panorama, the K-12 education company that uses Claude. Kennedy, formerly founder and CEO of Mesa (acquired by Panorama in 2023), said: “About 20% of students nationwide are now chronically absent, missing over 10% of school days, making coordinated support even more crucial.” In his usage, chronically absent means missing over 10% of school days. The case study presents the figure while saying that the pandemic worsened the challenges of identifying struggling students and supporting them in time.